**For a design review, I need to know which desktop safety measures the Claude SDK handles and which ones are on us.**

The beta computer toolset in Anthropic's Python and TypeScript SDKs has five steps to take before running on anything but a throwaway machine. The SDK applies one: gating actions that have real effects, and it does so through the `confirm` approval callable you supply. Four remain with your driver (the code operating the desktop) and your deployment:

- Isolate the desktop in a dedicated container or VM for each session.
- Keep terminals, run dialogs, and launchers off it unless the task needs one.
- Refuse input the desktop shouldn't honor by raising `ToolError`.
- Treat what's on the screen as untrusted.